**Older commits, an install and a key**

Evals that replay past tasks begin from older commits, so the CI checkout has to include them. In GitHub Actions this is handled by `fetch-depth: 0` on `actions/checkout@v4`:

```yaml
- uses: actions/checkout@v4
  with:
    fetch-depth: 0
- run: npm install -g @anthropic-ai/claude-code
```

The second step puts Claude Code on the runner. The step that runs the suite also needs credentials, supplied in its `env` block as `ANTHROPIC_API_KEY: ${{ secrets.ANTHROPIC_API_KEY }}`. These lines make up the setup of the example eval workflow in Claude Academy's AI-native SDLC playbook.